**Q: I work in marketing and I'm forever chasing reps for quotes and proof points for case studies. Would the Endgame plugin for Claude help with that, or is it all meetings and pipeline?**

It has a skill aimed at that need, called `customer-evidence`. The Endgame plugin's listing in the Claude marketplace describes three steps: the skill finds, evaluates and packages source-backed customer evidence for GTM (go-to-market) work. It is meant for requests for customer proof, examples, quotes, references, case-study material, win evidence or product feedback. Your two cases are both named there, since quotes and case-study material appear in that list. A request for customer references or for feedback about a product belongs to the same skill.